A penetration tester at a software company is handed a spreadsheet of flaws, each on its own row. None looks serious alone, yet she suspects that a few of them, used in sequence, would let someone in. She wants to see those links laid out.

Rubrik Code Guardian, an AI code security service powered by Claude, has a feature for this called attack path discovery. As its Claude Marketplace listing describes it, the feature shows where separate weaknesses link into a real route to a customer's systems, instead of presenting a long list of isolated flaws. The method is a review by Claude of a secure copy of the customer's GitHub or Azure DevOps repositories, tracing how weaknesses connect the way an attacker would. What the tester would receive is the route itself, showing which flaws join together.